An agent create or update in the Claude Managed Agents beta is rejected with a validation error when the roster of delegates includes an agent carrying its own `multiagent` setting. Which of the two types that agent uses makes no difference, and turning its workflows off does not make it eligible. A hierarchy in which subagents have subagents of their own is not allowed, because the coordinator of the session is the sole delegator. The rule at work is the maximum delegation depth of 1.